Coordinating a team's workload on proposal responses can be done from Claude by browsing projects and reviewing the questions and entries in them. The projects in question live in Loopio, an AI-powered RFP (request for proposal) and proposal response platform, and the connection comes from the Loopio plugin. Loopio calls this capability "SME Collaboration" in its Claude Marketplace listing, with SME standing for subject matter expert.